**`allowManagedPermissionRulesOnly` and `@inline` plugins**

`allowManagedPermissionRulesOnly` makes Claude Code ignore `allowed-tools` frontmatter in plugins loaded for one session only, whose ids end in `@inline`, when all three conditions hold:

- The session is a Code or Cowork session, other than a cloud session, for which the Claude Desktop app itself starts Claude Code.
- The managed settings set the key, not only an embedding host's parent settings.
- The session runs Claude Code v2.1.305 or later.

Outside those Desktop sessions, `@inline` plugins keep their `allowed-tools`, except one named `anthropic-skills`.